**Q: My assumption is that the Feature Dev plugin starts writing code as soon as I describe a feature. Is that how it behaves?**

No, it is designed to do the opposite. The Feature Dev plugin in the Claude marketplace is a structured 7-phase workflow for building features systematically, and its listing explicitly contrasts it with jumping into code. It first guides you through understanding the existing codebase, then clarifying the requirements, then designing the architecture thoughtfully. It also has you conduct quality reviews both before and after implementation. Implementation is the fifth of the seven phases, so four phases of preparation come ahead of it.